**Building the Google Cloud address for a session's event stream**

Three values are needed to follow a Managed Agents session's events (beta) on Google Cloud (Anthropic managed): a project, a workspace id and a session id. All three go into the URL path, together with the `global` location. The prefix ends at `/invoke`, and `/v1/sessions/$SESSION_ID/events/stream` is appended to it:

```
https://claude.googleapis.com/v1/projects/$ANTHROPIC_GOOGLE_CLOUD_PROJECT/locations/global/workspaces/$ANTHROPIC_GOOGLE_CLOUD_WORKSPACE_ID/invoke/v1/sessions/$SESSION_ID/events/stream
```

A `GET` to this address calls the Stream Events endpoint.